**`CLAUDE_CODE_AUTO_MODE_SERVER=0` after February 16, 2027**

This is an example of a setting that turns off auto mode's server-side safety checks in Claude Code:

```
CLAUDE_CODE_AUTO_MODE_SERVER=0
```

From February 16, 2027, it and other settings with the same effect will no longer apply in Claude Code 2.1.345 or later, according to Anthropic's notice of December 18, 2026. Self-hosted runners still call for action: there, such settings must be removed even though the change is in force.